**Q: My director wants numbers showing that our agent eval suite is worth maintaining. What would you track?**

A: For continuous evals, the CI suite that regression-tests an agent's configuration, Anthropic's AI-native SDLC playbook suggests two leading indicators and one lagging indicator. The first leading measure is the eval pass rate over time, which the suite reports on every run. The second is how long a production incident takes to become a permanent eval, since the playbook has each incident turned into a regression case. The lagging measure compares regressions caught in CI with regressions found in production, derived from the incident tracker.